Pass/fail evidence is the proper status of one eval pass in a Claude model × effort cost search. The pass answers a single question: did this cell (one model at one effort level) clear the quality floor, the minimum acceptable score? It cannot order two cells that finished close together, since sampling alone moves scores by several points. In a recorded example on a small eval set, the swing was about 8 points, with ±6 across repeats, so a narrower gap between two once-run cells identifies no winner.